Locating a person's data, routing the runbook and calculating deadlines for a data subject access request (DSAR) each depend on a detail of the team's practice. In the privacy-legal plugin of Anthropic's claude-for-legal repository, locating uses the list of systems where user data lives, the runbook goes to whoever handles DSARs, and deadlines come from the SLA (service-level agreement). Part 3 of the cold-start interview asks how many DSARs arrive, whether the user or a support team handles them, and what systems are involved, and passes the answers to `/dsar-response`.